Six invocations are suggested for testing how a Claude Code slash command handles arguments. With none, it should respond gracefully or give a useful message. One argument should fill the placeholder `$1`, and two should fill `$1` and `$2`. Extra arguments, as in `/cmd a b c d`, should all be captured or be ignored appropriately. `/cmd "arg with spaces"` tests that quotes are handled correctly, and `/cmd ""` tests the empty string. Together they form the Level 4 test matrix in testing-strategies.md, in the command-development skill of Anthropic's plugin-dev plugin.